**A job that pulls in dependencies before doing its real work**

Consider an agent in Claude Managed Agents that installs a library before analyzing a dataset. Its environment (the reusable sandbox config) has networking set to `limited`, the preferred mode, which grants only the access that the job calls for. Switching to `unrestricted` is unnecessary here, since that mode is meant for hosts that can't be listed in advance. The install step has its own switch under limited networking: set `allow_package_managers: true` on the environment.